While testing a mailer locally, Diego edited his `.env` file along with the real code change. Now his attempt to get a pull request opened halts with a warning about that one file.

`/ship`, the Claude Code command that opens a pull request, looks at each changed file's name before it commits. For a file such as `.env` or `password.txt`, it prints `By its name, this file may hold secrets`, or for several files, `By their names, these files may hold secrets`.

What Diego does depends on the contents. If the file holds no secret, he commits his work himself on a branch other than the default branch. If it does hold one, he sets it aside, for example in his shell:

```bash
git stash push -u -- <file>
```

Either way, he then runs `/ship` again with the same arguments.